**How a Claude Tag catch-up prompt works**

A Claude Tag catch-up prompt is an ordinary Slack message that mentions @Claude and asks for a summary. You can paste it in any channel that Claude is in. Claude then reads the history of the channel or thread and posts its progress in that thread. The finished recap lands in the same thread as the progress updates.

```text
@Claude catch me up on this channel since Monday.
```